**Q: My hook runs cleanup whenever a session ends, but I'd rather skip it when the session only ended because of a resume. Can the Claude Agent SDK for TypeScript tell me that's what happened?**

It can. Version 0.2.79 of the Claude Agent SDK for TypeScript added `'resume'` to the `ExitReason` type, the type whose values describe why a session ended. The value was added so that hooks can distinguish resume-triggered session ends from other ones. In your hook, compare the exit reason with `'resume'` and skip the cleanup when it matches. If you have a switch over `ExitReason` values written before 0.2.79, add a case for `'resume'` so that it gets its own handling.